One morning, Siobhan's deployment service starts refusing new Claude Code sessions while older ones still get through. Weeks earlier she had copied a single Anthropic public key into the service's configuration file.

Pinning one key is the likely cause. Anthropic periodically rotates the keys that sign session tokens (the JWT in `CLAUDE_CODE_SESSION_ACCESS_TOKEN`) for Claude Code self-hosted environments, a public beta on Team and Enterprise plans. After a rotation, new tokens are signed with a new key. Keys from before the rotation stay in the published JSON Web Key Set (JWKS) long enough for tokens they signed to keep verifying.

Siobhan should load the whole set from `https://api.anthropic.com/v1/code/.well-known/jwks.json` and select the key by the token header's `kid` field. When a token arrives with a `kid` absent from her cached set, the service refetches the JWKS once and rejects the token only if the key is still missing.